**Q: My Claude Code teammate's status bar says Manual, yet it edits files without asking. Why?**

The lead's mode is probably overriding it. In Claude Code's experimental agent teams, an in-process teammate (viewed through the agent panel) that isn't in plan mode runs in the lead session's mode while the lead is in `acceptEdits`, `auto`, or `bypassPermissions` mode. Switching the teammate to Manual doesn't change that, even when its status bar shows Manual.

To make the teammate ask before it edits, press Enter on the `main` row in the agent panel and switch the lead to Manual mode too. The change reaches further than that one teammate: the lead then asks as well, and so does any other teammate in Manual mode.